The effort parameter, which trades Claude's intelligence against token spend, is one of three adjustments for a coding product built on Claude Opus 4.8. Set it to `xhigh` or `high`. The other two adjustments concern the product itself: add autonomous features such as an auto mode, and cut down how many human interactions users must supply. Together these aim to maximize performance and token efficiency at once, since Claude Opus 4.8 tends to spend more tokens in interactive settings, primarily by reasoning more after user turns.